**One of my Claude Agent SDK subagents doesn't need any of our CLAUDE.md instructions. Can it start without them?**

In TypeScript, set the boolean `omitClaudeMd` to `true` in its `AgentDefinition`. The user, project and local CLAUDE.md files are then left out of that agent's initial context.

```typescript
const agents = {
  "style-checker": {
    description: "Checks code style.",
    prompt: "You check code style.",
    omitClaudeMd: true
  }
};
```

Four limits apply. Managed policy files still load. The field is ignored when the agent runs as the main thread agent. It requires TypeScript Agent SDK v0.3.271 or later. The Python SDK's `AgentDefinition` doesn't have this field at all.